To find out the state of a customer-managed encryption key that a Claude API organization webhook (beta) just reported as failed or recovered, validate it through the Admin API. The credential is either an Admin API key or an `org:admin` token, and the right moment is after your endpoint has responded `2xx`. The key's ID is already in the event: take the `ekey_` string from `data.id` and place it in the path.

```
POST /v1/organizations/external_keys/ekey_011CZkZFr7KpXc4nMgSvQh3w/validate
```